An engineer at an architecture firm built a design review tool in which colleagues join a browser video session. When one of them begins presenting drawings, nothing changes on anyone else's screen, since her code never reacts to what other participants do.

Her tool uses the Zoom Video SDK for Web. The partner-built Zoom plugin in `anthropics/knowledge-work-plugins` has a video-sdk/web skill that marks this point as critical: "The SDK is event-driven, you must listen for events". An application registers handlers with `client.on`, and receiving a screen share depends on the `active-share-change` event:

```javascript
client.on('active-share-change', async (payload) => {
  if (payload.state === 'Active') {
    await stream.startShareView(canvas, payload.userId);
  } else {
    await stream.stopShareView();
  }
});
```

Here `stream` comes from `client.getMediaStream()`. Chat messages arrive through `chat-on-message` and recording status through `recording-change`. The skill covers the required events in `examples/event-handling.md` and lists all event types in `references/events-reference.md`.